A homework-help site gives every student's agent session a spending limit. One student with a long physics problem set suddenly can't send follow-up questions: each one returns a 400, and the site's retry loop keeps resending it.

The session is a Claude Managed Agents session (beta, header `managed-agents-2026-04-01`) created with async tools, the option set by the `async_tools` field. Follow-up questions travel as `user.message` events, and the API rejects such an event with status 400 once the session has reached its budget.

The fix is to raise the budget or remove it. When raising it, note that the amount is in cents, so "500" means $5. A 400 on `user.message` has other possible causes too, such as a workspace that doesn't allow the session's inference geography, so the site should confirm that the budget is the cause before changing it.